**How the `brand-guidelines` skill applies color**

`brand-guidelines`, the example skill that gives Claude Anthropic's brand styling in the November 19, 2025 article "How to create Skills," uses RGB color values for precise brand matching. It applies them through python-pptx's `RGBColor` class and says this approach maintains color fidelity across different systems. For text, the skill selects color based on the background and preserves text hierarchy and formatting.